**Where the markup and styling for a Linked billing button come from**

What markup, styling, palette and logo should a front-end engineer use for the button that goes with Linked billing? Anthropic's Claude Platform documentation supplies all four, as HTML, CSS, colors and a logo. Linked billing lets an app bill Claude API requests to the Claude organization of a customer who has approved it. The feature is in beta as part of Claude Platform OAuth, which is prerelease software that may change and may not suit production. The button covered by these materials is named "Link your Claude organization."